Sometimes you want Claude Code to run without the claude.ai connectors it would normally fetch, but only for the shell you're working in now, with no edit to a settings file. An environment variable covers that case. It does what `"disableClaudeAiConnectors": true` does, scoped to the current shell session instead of a settings scope. The variable is `ENABLE_CLAUDEAI_MCP_SERVERS`, and you set it to `false`, as in `ENABLE_CLAUDEAI_MCP_SERVERS=false claude`.